Every Monday, the owner of a cosmetics brand messages her one developer: "Why did sales dip last week?" He then spends the morning writing queries by hand and pasting results into chat.

The Claude for commerce merchant agent, which supports people running a store, can take these questions. It explains how the business is doing: why a metric moved, which segment drove the movement, and how pace compares against a comparable period. The agent reaches the brand's analytics through a backend interface that the developer implements.

An optional analysis delegate is also available. It runs read-only queries under a time and size budget, so its queries don't modify data and stay within limits. The blueprint's retail example shows the delegate working over a SQL view with fictional data.

Claude for commerce is an open-source reference implementation to fork and adapt, found at https://github.com/anthropics/commerce-agents.